**Homepage is on `app.example.com`, OAuth redirect is on `auth.example.com`. I've heard that sibling subdomains are a problem when publishing a Linked billing app. Is that true for invoiced organizations too?**

No. If your organization has invoiced billing, meaning Anthropic invoices it for API usage and it doesn't buy prepaid credits, the publishing rule for redirect URIs doesn't apply to your app. You can leave both addresses where they are.

What you heard describes the standard domain rules for Linked billing in the Claude Platform OAuth beta. Under those rules, a homepage on `app.example.com` doesn't cover a redirect URI on `auth.example.com`, and the fix is to put the homepage on `example.com`. With invoiced billing, you prove no domain and need no homepage to publish, and your redirect URIs aren't held to that rule.